**I assumed the built-in shell and file tools in Managed Agents ask before doing anything. Do I need to set policies on them?**

They don't ask by default. The agent toolset in Claude Managed Agents (beta) defaults to `always_allow`, a permission policy under which every call runs with no approval. That policy is the recommended one for `read`, `glob` and `grep`, which read sandbox files and change nothing.

For `bash`, `write` and `edit`, set `auto` so the server evaluates each call. Go further and use `always_ask`, which holds the call for approval, on any of those three whose changes outside the sandbox you couldn't undo. If your application relays end-user text into the session, put `always_ask` on `bash`.